# Decision guide: which credential goes with a telemetry destination update

The Claude API endpoint `POST /v1/organizations/telemetry_destinations/{destination_id}` changes a telemetry destination, which is an organization's OTLP/HTTP endpoint for exported OpenTelemetry spans. It can be called directly, through Claude Platform on AWS, or through Google Cloud (Anthropic managed). The platform decides both the base URL and the authentication in a curl request.

| Platform | Host | Authentication |
|---|---|---|
| Direct Claude API | `api.anthropic.com` | `Authorization: Bearer $ANTHROPIC_API_KEY` |
| Claude Platform on AWS | `aws-external-anthropic.$AWS_REGION.api.aws` | AWS SigV4 signature made by curl |
| Google Cloud (Anthropic managed) | `claude.googleapis.com` | Bearer token from Application Default Credentials |

**If you work through Google Cloud (Anthropic managed),** the header name is the same `Authorization: Bearer` that the direct API uses, but the value comes from `gcloud auth application-default print-access-token`. The whole request looks like this:

```bash
curl https://claude.googleapis.com/v1/projects/$ANTHROPIC_GOOGLE_CLOUD_PROJECT/locations/global/claudeOrganization/invoke/v1/organizations/telemetry_destinations/$DESTINATION_ID \
    -H 'Content-Type: application/json' \
    -H 'anthropic-version: 2026-10-21' \
    -H "Authorization: Bearer $(gcloud auth application-default print-access-token)" \
    -d '{}'
```

Before running it, swap the empty `{}` for a body with one or more fields, such as `{"display_name": "Production traces"}`, since the endpoint expects at least one.

**If you work through Claude Platform on AWS,** leave the bearer header out. Sign with `--aws-sigv4 "aws:amz:$AWS_REGION:aws-external-anthropic"` and `--user "$AWS_ACCESS_KEY_ID:$AWS_SECRET_ACCESS_KEY"`, and add the `x-amz-security-token` and `anthropic-workspace-id` headers. The Google Cloud command above has no `anthropic-workspace-id` header.